`ant beta:worker poll` and `ant beta:worker run` are commands of `ant`, the Anthropic CLI, and they belong to self-hosted sandboxes in Claude Managed Agents.

```
ant beta:worker poll
ant beta:worker run
```

The feature's other identifiers include `EnvironmentWorker.run` and `handle_item`, `environments.work.poller` with `drain`, and `beta_agent_toolset`. Self-hosted sandboxes also support webhook-driven wake, meaning a wake triggered by a webhook.